Some production incidents call for work that goes past the initial response brief: finding the root cause, gathering evidence and planning remediation. The Rootly plugin for Claude, listed in the Claude plugin marketplace for incident management, includes a deep investigator meant for these three tasks. Its name in the plugin is `incident-investigator`.